# How to debug a failing hook script in Claude Code

Claude Code reports a failing command hook in the transcript with text such as `PreToolUse:Bash hook failed` or `PreToolUse:Bash hook error: ...`. One cause is a script that exited with a non-zero code unexpectedly. These steps isolate the fault.

**1. Run the script by hand.** Command hooks receive JSON on stdin, so pipe in a sample and print the exit code:

```bash
echo '{"tool_name":"Bash","tool_input":{"command":"ls"}}' | ./my-hook.sh
echo $?  # Check the exit code
```

**2. Make it executable.** A script that isn't running at all needs the execute bit:

```bash
chmod +x ./my-hook.sh
```

**3. Fix the path.** For "command not found", refer to the script by an absolute path or through `${CLAUDE_PROJECT_DIR}`. Adding `"args": []` to the hook switches it to exec form, in which the script is spawned directly with no shell, so shell quoting no longer matters.

**4. Supply a JSON parser.** For "jq: command not found", install `jq`, or do the parsing in Python or Node.js.

**5. Inspect the output.** An exit code of 0 doesn't clear the script, because two stdout errors occur even then. A JSON validation message says that stdout parsed as JSON and then failed schema validation. A JSON parse message says that stdout looked like a JSON object but wasn't valid JSON. Repair a parse failure by replacing string concatenation with an encoder, which escapes quotes and backslashes inside values:

```bash
jq -n --arg reason "$REASON" '{decision: "block", reason: $reason}'
```